Giving a sandbox time to save what the agent changed in its memory stores matters before a session is removed, since deleting a session in self-hosted Claude Managed Agents loses anything not yet saved. The step that provides this time is archiving the session ahead of the deletion. Unsaved memory store changes also disappear when a sandbox on Kubernetes or Docker Compose is stopped mid-turn by the 1-hour limit.